**Q: I'm curious about the non-technical side. Do people at Doppel outside engineering get any use out of Claude, or is it just a developer thing there?**

Everyone at Doppel, the anti-phishing and social engineering defense company, has access to Claude, and Anthropic's case study reports that every team uses it in some way. The sales team has Claude turn a narrative into a technical document, and it uses Claude to red-team an argument, meaning to test it for weak points, before it reaches a customer. Marketing uses Claude to find keyword and content gaps in SEO (search engine optimization) data. Claude also answers product support questions in Slack.